**No video appears in a Zoom Video SDK for Windows app**

When an app built on the Zoom Video SDK for Windows shows no video, the Zoom plugin's `video-sdk/windows` skill traces the problem to a missing call: video was never started. Its remedy belongs in `onSessionJoin`, the delegate callback for joining a session. There the app obtains the video helper from the SDK and starts video:

```cpp
IZoomVideoSDKVideoHelper* videoHelper = sdk->getVideoHelper();
videoHelper->startVideo();
```

The method that was left out is `startVideo()`. The Zoom plugin is partner-built and lives in anthropics/knowledge-work-plugins.